`CallError::Api` and `CallError::Decode` are two variants of `CallError`, the error type for failed calls in the Anthropic Rust SDK (beta). The first holds an error sent by the Claude API. The second signals a response that doesn't match its type. Within the `Api` variant, `kind()` tells errors apart; a value equal to `ApiErrorKind::RateLimit` marks a rate limit.

```rust
match client.messages().create(params).await {
    Ok(message) => println!("{}", message.text()),
    Err(CallError::Api(error)) if error.kind() == ApiErrorKind::RateLimit => {
        eprintln!("Rate limited: {error}");
    }
    Err(error) => return Err(error.into()),
}
```